**Q: Does the XMemo plugin for Claude connect to xmemo.dev?**

Yes. The XMemo plugin in the Claude marketplace includes a connector named Xmemo, and its listing says that this connector connects to xmemo.dev. Note the spelling: the plugin is written XMemo, while the connector appears as Xmemo. The connector is one of three kinds of components in the plugin, alongside six skills and seven hooks. XMemo itself is described in its listing as a user-owned memory that Claude shares with the user's other AI tools.